**`create_answer_prompt` and its ordering**

`create_answer_prompt` builds the final prompt in the Claude Cookbook's Pinecone RAG tutorial, a Python notebook published February 18, 2024 for claude-2.1. It places the formatted search results at the start, follows them with an instruction to answer using the results inside the `<search_results></search_results>` tags, and wraps the user's question in `<question></question>` tags. The helper `format_results` supplies the tagged results.

```python
def create_answer_prompt(results_list, question):
    return f"""\n\nHuman: {format_results(results_list)} Using the search results provided within the <search_results></search_results> tags, please answer the following question <question>{question}</question>. Do not reference the search results in your answer.\n\nAssistant:"""
```